**How to get Claude's help with a dataset that you cannot share**

Getting help on sensitive data without sharing it is one of the stated outcomes of AI Fluency for Scientists, a beta course on Claude Academy. The other two are asking for checkable answers (code, assumptions and sources shown) and handing off a whole workflow while testing whether the result can be trusted.

**1. Decide whether the data may be shared.** Ask whose data it is, whether it could identify a person, and whether your agreement with the tool covers it.

**2. Describe the data instead of sending it.** Start a new chat at claude.ai. The course's sample prompt asks for a stand-in file, meaning invented rows in the same format as the real ones:

```text
I have a patient dataset that I can't share with you. Each row is one patient. The columns are: age in years, sex, treatment group (A or B), a blood marker at the start, the same marker at 12 weeks, and whether the patient dropped out.

Make up a stand-in file with 40 rows in this format. Then write code that compares the change in the marker between the two groups, and test it on the stand-in file. Tell me how to run the same code on my real file, on my own computer, outside Claude.
```

For your own work, replace the column list with yours.

**3. Look at what you got.** You should have code that runs, obtained without sharing any data.

**4. Run it outside Claude.** Before you paste an error message or a result back into the chat, check it for patient or other restricted data.